**How long should a risk detection check take on self-hosted Claude Managed Agents, and what will the results look like once it's done?**

A check can take several minutes. Until it ends, the **Risk detection** page in the console on your server shows **Check running**, so seeing that label for a few minutes is expected.

After the check ends, the page has one row for each risk and agent. High risk comes first, which puts the most serious rows at the top. From there, select a risk and then a session to see the finding, the evidence, and a recommended fix.